Streaming refusals are refusals that occur while a Claude API response is being streamed. A refusal means a safety classifier declined the request, and it can end a response partway through. With streaming, that ending can come after text is already on screen. Apps that stream therefore need to handle this case too. The general rule for any refusal is to discard partial output and show the explanation or a custom message.